# Questions about activation in Agent Skills clients

**What does activating a skill mean?**
In an agent that supports Agent Skills, the model first sees only a catalog of skill names and descriptions. Activation brings one skill's full instructions into the conversation context once the model or the user selects it. In progressive disclosure, the staged loading of skill content, this is tier 2.

**Does the agent need a keyword matcher to pick skills?**
Most implementations don't build one. They skip harness-side trigger matching and keyword detection, and rely on the model to read the catalog and judge which skill fits the task.

**How does the model learn the procedure?**
From a short instruction block placed alongside the catalog. It says that skills exist and explains when and how to load them, in wording that fits the agent's activation mechanism.

**How long should that block be?**
A few lines. The detailed instructions live in the skill and reach the model after loading.

**What does it say when the agent has a dedicated activation tool?**
It tells the model that when a task matches a skill's description, it should call the tool, for example `activate_skill`, with the skill's name to load the full instructions.

**Why build such a tool if the model can already read `SKILL.md` files?**
Compared with a raw file read, the tool can enforce permissions or prompt for user consent, record activations for analytics, list bundled resources like `references/*`, keep or remove the YAML frontmatter, and wrap the content in structured tags so that it can be identified during context management.